**What decides which sub-transactions a TRES Finance rollup rule picks up?**

Four dimensions, taken together, according to the tres-rollup-rules skill in the TRES Finance plugin for Claude Code. A rollup rule, which merges repetitive sub-transactions into one entry per interval, is keyed on `internalAccount` (the wallet), the asset key, the platform, and `balanceFactor` (the direction). That combination defines exactly which sub-transactions the rule claims. You can narrow the match further with optional discriminating filters: fees, methodIds, subtxType, amount bounds and counterparties. The skill requires that everything Claude discovers and proposes maps onto this shape of four keys plus optional filters.